**Q: Beginner question. Lots of tool-use events stream past in my Claude Managed Agents session. How can my code tell which ones need a yes or no from me?**

Read the `evaluated_permission` field on each tool-use event. When its value is `ask`, that call is paused, and it stays paused until your client sends a `user.tool_confirmation` event to the session.

In outline, as plain pseudocode:

```text
on each tool-use event:
    if evaluated_permission is "ask":
        send user.tool_confirmation
```

Do this check as each event arrives. An unanswered `ask` call waits indefinitely, and if async tools aren't in use, it blocks new messages too. Custom tools are a separate duty: calls to them show up as `agent.custom_tool_use` events, which your code also has to handle.